**Organization-level activity types in the Claude Compliance API**

`org_capability_grant_added` and `org_capability_grant_removed` record a capability grant added to or removed from a workspace, a role, or a cloud account linked in the Verification Portal. Other organization-level values of `activity_types[]` on `GET /v1/compliance/activities` include `org_analytics_api_capability_updated` (the analytics_api capability was enabled or disabled), `org_ban_appeal_submitted` (a member asked Anthropic to review a ban on the organization), `org_bulk_delete_initiated` (bulk deletion began), `invoice_collection_method_updated` (the invoice collection method changed) and `managed_organization_setup_completed` (setup of a managed AWS Marketplace organization finished).